**Orphaned task folders: does anything clean them up?**

Yes, under one condition. Claude Desktop on third-party (3P) can end up with the folder of a new task that stopped before the app saved it, so the folder has no session record. Automatic deletion removes such a folder only if both `chatSessionRetentionDays` and `taskSessionRetentionDays` are set. Setting just one of the keys isn't enough.

The timing follows the longer of the two periods, counted from the last change in the folder. With `chatSessionRetentionDays` at 30 and `taskSessionRetentionDays` at 90, for example, the app deletes the folder once nothing in it has changed for 90 days.